**`REG_SZ` and `REG_DWORD` for Claude Desktop on 3P on Windows**

`REG_SZ` is the registry type to use for Claude Desktop on third-party (3P) policy values on Windows. Each value goes directly under the policy key, `HKLM\SOFTWARE\Policies\Claude` for the machine or `HKCU\SOFTWARE\Policies\Claude` for the user, and not inside a subkey, because the app never reads subkeys. `REG_DWORD` is also accepted for boolean and integer keys, where the app reads it as its decimal value.